**Support reply: "Uploads fail on our own server, and the fix breaks our hosted calls"**

*Ticket summary:* A team calls both the hosted Claude service and a self-hosted Claude Managed Agents server. File uploads to their own server returned `400`. They added a beta identifier to all traffic, and the hosted service then refused their requests.

Hello,

Both symptoms come from one identifier, `self-hosted-files-2026-12-09`. The Files API on a self-hosted server is in preview, and the server expects this beta on every request that involves a file. Uploading, listing, reading, downloading or using a file without it produces the `400` error that you saw first. In all other respects an upload is written the way you write it for the hosted service.

The second failure is expected as well. The hosted service refuses this beta, so it may only go to your own server. Remove it from whatever adds it to all traffic, and attach it per destination.

How you attach it depends on the client:

- **SDK.** Pass the beta with each call, not once on the client. In Python, listing a session's files looks like this:
  ```python
  betas = ["managed-agents-2026-04-01", "self-hosted-files-2026-12-09"]
  client.beta.files.list(scope_id=session_id, betas=betas)
  ```
  SDK session calls add the Managed Agents beta, `managed-agents-2026-04-01`, without any action from you.
- **`ant` CLI.** Supply the files beta through `--beta`. Session commands need a second value too, `--beta managed-agents-2026-04-01`.
- **cURL.** Put `self-hosted-files-2026-12-09` in the `anthropic-beta` header.

If a `400` comes back later, check message requests as well as uploads. A request that only uses an existing file counts as a file request and needs the beta.